**`platform_spend_limit_updated` and its `ignore` field**

`platform_spend_limit_updated` is logged in Anthropic's Compliance API feed (`GET /v1/compliance/activities`) in three cases: the amount of an org-level spend limit changed, the limit was snoozed, or its snooze was removed. The optional boolean `ignore` says whether the limit is being snoozed (ignored). It is unset when the amount changed. This excerpt shows a snooze:

```json
{
  "type": "platform_spend_limit_updated",
  "ignore": true
}
```